Marcus writes firmware tooling, and his repository has a `parsers/` folder with its own conventions file for Claude Code. At the start of a session launched from the repository root, he asked about those conventions and Claude didn't know them. A few minutes later, after it opened a parser, it did.

That timing is how Claude Code handles `CLAUDE.md` (persistent instructions) and `CLAUDE.local.md` (private preferences) in subdirectories beneath the working directory. It discovers them but does not load them at launch. Each one loads once Claude reads, writes, or edits another file in that subdirectory. Viewing a file through a Bash command that counts as a read, for example `cat` or `head` on a single file, triggers the load as well.

To bring the parser conventions in, Marcus can ask Claude to read a source file in `parsers/`.